A browser on which someone chose to skip Claude's two-step verification loses that exemption when a Claude Enterprise organization signs the person out, and the second step returns at the next sign-in there. Their phones, desktop apps, and browsers also stop receiving Claude's push notifications once the registrations are removed, an asynchronous job that usually needs no more than a minute but on rare occasions runs longer. Both effects come from the beta Admin API call `POST /v1/organizations/users/{user_id}/sign_out`. Status 200 from that call is not proof that either one has happened.